**Newbie question: must I `pip install mcp` on my laptop before trying the demo server for Claude's MCP tunnels?**

You can skip that, since the container installs the package as part of its start command. In the Docker Compose quickstart for MCP tunnels on Claude Platform (research preview), the demo server is the `hello-mcp` service:

```yaml
hello-mcp:
  image: python:3.13-slim
  working_dir: /app
  volumes:
    - ./hello_server.py:/app/hello_server.py:ro
  command: sh -c "pip install --quiet mcp && python hello_server.py"
  restart: unless-stopped
```

Your part is to have `hello_server.py`, the Python sample server, in the deployment directory. Compose mounts it read-only at `/app/hello_server.py` in a `python:3.13-slim` container, and `/app` is the working directory from which the script runs once `mcp` is installed.